**What `--reference-audio` does not carry between video segments**

Voice continuity across the segments of a Seedance 2.0 reference-to-video (R2V) piece is handled with `--reference-audio`, but instructions that suppress music and subtitles do not travel with it. Writing them in the first segment's prompt alone is therefore not enough. Each segment's prompt has to repeat both lines:

```
No music score. No subtitles or on-screen text.
```

The rule appears in `no-music-no-subtitles.md`, a reference file of the QuickDesign skill in the GitHub repository anthropics/claude-plugins-community.